**No dry-run in the `sideload-addin` scripts**

The `sideload-addin` scripts of Anthropic's claude-for-msft-365-install plugin install a local Claude Office add-in manifest directly, without a dry-run step, because sideloading is additive and idempotent. The `clear-addin-cache` scripts differ: they are destructive, so they dry-run by default. Since the install names its entry by the add-in `<Id>`, removal is the exact inverse, and the sideload script prints the precise remove command on completion.

```bash
./scripts/clear-addin-cache.sh --id <GUID> --apply
```

```powershell
.\scripts\clear-addin-cache.ps1 -Id <GUID> -Apply
```